**Usage per linked customer: UI, API, or both?**

*I run a small app on Claude Platform OAuth linked billing. Our product manager wants to browse usage, and I want to pull it from a script. Is either possible?*

Both are. Your product manager can open the User profiles page in the Claude Console at https://platform.claude.com/customers/user-profiles. Each customer has a user profile in your organization, and the page lists **Requests**, **Tokens** and **Your spend** for each one.

For your script, reading usage from a back end requires an Admin API credential. That is a separate item from the operator service account token that checks a customer's link status, so provision it on its own. Claude Platform OAuth is a Beta Service.